While linking Claude to her company's Microsoft tenant, Greta, a Security Administrator, is stopped by a Microsoft request for admin approval.

She is setting up sensitivity label blocking, a beta feature for Claude Enterprise plans that keeps Claude from content with chosen Microsoft Purview labels. The Microsoft account that connects the Entra tenant needs one of these roles:

- Global Administrator
- Privileged Role Administrator
- Compliance Administrator
- Compliance Data Administrator
- Security Administrator
- Azure Information Protection Administrator

Greta's role qualifies, but Microsoft may also ask for approval the first time. A Global Administrator or Privileged Role Administrator can approve while connecting. Greta holds neither role, so she asks one of them to approve and then connects again. If her organization uses Privileged Identity Management, she activates her role before signing in.